**`decision: award` in `quote-build`**

`decision: award` on a selection record, the record of which bid the buyer chose, lets the `quote-build` skill price a sourced line. Under the supplier-bid contract of Anthropic's claude-for-manufacturing plugin, when the record matches a quote line's operation, `quote-build` prices the outside-processing line from the awarded break. It cites the supplier, `bid_ref`, `received_at`, `decided_by` and `decided_at`. The production lead time goes to the date check.

```yaml
decision: award
decided_by: "Dana Whitfield"
decided_at: 2026-10-27T10:05:00-04:00
```